**Can Claude Opus 4.6 draw things? I'd like to upload a rough whiteboard photo and get a cleaned-up picture back.**

It can read the photo, but it can't send a picture back. Claude Opus 4.6, which you call on the Claude API with the model ID `claude-opus-4-6`, accepts two kinds of input, text and images, and produces one kind of output, text. Your whiteboard photo is valid input, and you can send written instructions alongside it. Whatever comes back will be text, such as a description of the boxes and arrows on the board or a written list of the steps it shows. An image file is not among its outputs.